**With proxy-only egress on, the Claude apps gateway still blocks metadata IPs itself, doesn't it?**

It doesn't check the address that a proxied hostname resolves to. Proxy-only egress (v2.1.277 or later) means the gateway hands hostnames to your forward proxy unresolved, so the proxy has to do the blocking. Configure it to refuse these destinations both by name and by resolved address:

- cloud metadata endpoints, such as `169.254.169.254` and `metadata.google.internal`
- link-local addresses
- the proxy host's own loopback
- the unspecified address, `0.0.0.0`

A name-only blocklist isn't enough, since the resolved address has to be refused as well. Enable the mode only when the proxy's allowlist is at least as strict as the gateway's own check.